A developer has spent weeks drafting an optional capability for the Model Context Protocol (MCP) alone, and she hopes it will become officially recommended. Her plan for feedback is to email a few friends who build MCP servers.

SEP-2133, created on 2025-01-21, expects a more organized channel for official MCP extensions, the extensions developed and recommended by MCP maintainers. It says that extensions SHOULD have an associated working group or interest group. The group has two purposes: to guide the development of the extension and to gather community input.

The keyword for official extensions is SHOULD, not MUST, and either kind of group satisfies it. She should therefore seek a working group or interest group to associate with her extension. Because SEP-2133 is preserved as a historical record of the accepted design, the current MCP specification and its changelog give the authoritative requirements.